While reviewing a pull request, a platform lead at a logistics firm asks which settings his colleague cannot leave out when attaching a Bundle to Slack, and whether they can be edited safely later. In the Anthropic Terraform provider, the `anthropic_beta_claude_tag_bundle_target` resource has two required arguments, both strings. `bundle_id` is the Bundle's identifier and starts with `capp_`. `type` says what kind of target is meant and takes either "slack_channel" or "slack_workspace".

```terraform
bundle_id = "capp_011CZkZjLP1cWxj5EtMmdgbq"
type      = "slack_channel"
```

Neither argument can be updated in place. If the colleague later points the block at another Bundle, or switches `type` from "slack_channel" to "slack_workspace", Terraform destroys the existing resource and creates a new one.